A translation agency runs an overnight agent and wants a spending cap that reflects its own costs, including the hours that the agent runs. The agency hosts Claude Managed Agents on its own server and calls a model under a model ID of its own.

Session budgets, the spending limits placed on a session, are the matching feature, but they need pricing work on a self-hosted server. The server measures spending against its own prices. By default these are Anthropic's list prices as of the release that the agency installed. Two goals require the agency to set its own prices on the server: counting running time toward the budget, and using a budget with its own model ID. When entering a budget, the developer gives the amount in cents, so "500" means $5.